Two agents share a budget line at a property management firm, and the lead developer wants both to cost less. The first checks the rent balance of every unit in a building. The second diagnoses maintenance complaints: it reads one record, thinks about it, and only then decides what to fetch next.

Programmatic tool calling in the Claude Messages API suits the first agent. With this feature, Claude writes a script that calls the tools, the code execution tool runs it in a container, and Claude reads only what the script prints. That fits lookups that don't depend on each other, like the rent balances.

The second agent gains little, because Claude has to reason over each result before it makes the next tool call. To confirm, the developer can run usual traffic with and without `allowed_callers`, the field marking script-callable tools, and compare billed input tokens.